**Complying with the MCP version that adds mirrored headers**

An implementation of the Streamable HTTP transport does not comply with the Model Context Protocol (MCP) version that introduces mirrored request headers if it omits them, since they are mandatory in that version. SEP-2243, created on 2026-02-04, sets this rule for the headers that copy the JSON-RPC method and the tool name, prompt name or resource URI. Those headers are `Mcp-Method`, sent on every request and notification, and `Mcp-Name`, sent on `tools/call`, `resources/read` and `prompts/get`.